Thousands of experimental data points, all needing quick analysis, come out of the chemistry lab at a North American carbon removal company. Claude is used there for two things: designing experiments and speeding up the analysis of their results. Anthropic's case study describes this as part of the research and development work at Charm Industrial.